**Q: Our setup job for Claude Tag may attach the same Bundle to the same Slack channel twice. I assume the second call just hands back the attachment that's already there?**

That assumption holds. When a Claude Tag Bundle is already attached to a Slack channel or workspace, calling Attach Bundle for that same channel or workspace returns the existing Bundle Target, which is the record of that attachment. The endpoint is in Anthropic's beta Organization API:

```http
POST /v1/organizations/claude_tag/bundles/{bundle_id}/targets
```

Detaching behaves differently when repeated. A second call to Detach Bundle, at `DELETE /v1/organizations/claude_tag/bundles/{bundle_id}/targets/{target_id}`, returns 404.